**My assumption is that Anthropic's Go library can only reach endpoints it has typed methods for, and that anything else needs a separate HTTP setup with my own retry logic. Is that right?**

That isn't the case. The Anthropic Go SDK is typed for convenient access to the documented Claude API, but the client also has generic methods for undocumented endpoints: `client.Get`, `client.Post` and other HTTP verbs.

```go
var (
	params map[string]any
	result *http.Response
)
err := client.Post(context.Background(), "/unspecified", params, &result)
if err != nil {
	panic(err)
}
```

Here `"/unspecified"` stands in for the path you want to call. The `RequestOptions` set on the client, meaning the `option` values given to `anthropic.NewClient()`, are respected on these requests, and that includes retries.